# Thinking and tool use under Claude's two thinking modes

The Claude Messages API has an older thinking mode and a newer one. Extended thinking is turned on with `thinking.type` set to `"enabled"` and sized with `budget_tokens`. Adaptive thinking is turned on with `"adaptive"` and tuned with `output_config.effort`. For applications that give Claude tools, the two modes differ in four ways.

The first is timing. Extended thinking places reasoning at the beginning of each assistant turn. Adaptive thinking reasons when the request calls for it, so a response may arrive with no thinking block. A tool loop should therefore inspect `block.type` for each item in `response.content` and should not presume a fixed order.

The second is interleaved thinking, the ability to think between tool calls. Extended thinking offers it only with a beta, and only on certain models. Adaptive thinking includes it, so thinking between calls is always possible. A migrated application deletes `interleaved-thinking-2025-05-14` from its list of betas.

Turn structure is the third difference. When extended thinking is on, a thinking block has to lead the final assistant turn. Adaptive thinking lifts that requirement and accepts any block in the first position.

The fourth concerns forced tool use. Combined with extended thinking, it produces an error. Combined with adaptive thinking, the result varies from model to model, so no single rule covers it.

Which column of rules applies is partly fixed by the model. Claude Haiku 4.5 and the deprecated Claude Opus 4.5 have extended thinking only, so tool applications that use thinking on them keep `budget_tokens` and the extended thinking rules until they move to a model with adaptive thinking.